A real estate chat product lets brokerages choose which Claude model powers their assistant. The developer wants app-triggered conversation summaries and needs to know which choices allow them.

On-demand compaction, a beta Claude API feature (header `compact-2026-09-04`) that summarizes a conversation when the application asks, supports these models:

- Fable: `claude-fable-5-2`, `claude-fable-5-1`, `claude-fable-5`
- Mythos: `claude-mythos-5-2`, `claude-mythos-5-1`, `claude-mythos-5`, `claude-mythos-preview`
- Opus: `claude-opus-5-6`, `claude-opus-5-5`, `claude-opus-5`, `claude-opus-4-8`, `claude-opus-4-7`, `claude-opus-4-6`
- Sonnet: `claude-sonnet-5-6`, `claude-sonnet-5-5`, `claude-sonnet-5`, `claude-sonnet-4-6`
- Haiku: `claude-haiku-5-5`

A brokerage on `claude-haiku-5-5` or `claude-sonnet-4-6` is covered, as is one on `claude-opus-5-6`. To check support from code, the app can call the Models API with the beta header and read the model's `capabilities.compaction` value.